"What happens when you talk to AI?" is a video tutorial on Claude Academy that runs 5 minutes. Its subject is the short pause after a person sends a message to an AI, when the system appears to be "thinking." The video walks through what is going on under the hood at that point. It can be found at https://academy.claude.com/tutorials/what-happens-when-you-talk-to-ai.